Home brewers keep one chat open with a Claude API companion for the weeks a batch takes to ferment. The developer has shortened the prompt and dropped several tool definitions, and intends to ship the change to every chat tonight.

These trims edit `system` or `tools`, and a conversation already in flight pays for that. Its prompt cache restarts. On models that run the preserved-thinking check (listed on Anthropic's Preserved thinking page), the thinking blocks in its history, which hold the model's earlier reasoning, also become invalid.

Where the harness can do so, the trimmed configuration should go to new conversations only. Where it cannot, the developer should write down what the running chats will pay at deployment. For tools, the form of deferral that stays valid is declaring them up front with `defer_loading`, which, together with tool search, loads rarely used definitions only when needed.